Changing how a Claude Managed Agents (beta) agent behaves does not call for a second agent. Modifying the existing one raises its version number, leaves sessions in progress on their pinned version, and hands the newest version to sessions created later, except those that request a specific one through `{type: "agent", id, version}`. For an agent that is not synced from files by `ant apply`, the endpoint for this is `POST /v1/agents/{id}`.